# The sandbox around an MCP app widget

MCP app widgets, the in-chat interfaces covered by the `build-mcp-app` skill in Anthropic's `mcp-server-dev` plugin, run inside an iframe with two layers of restriction. One is the HTML `sandbox` attribute. The other is a restrictive Content-Security-Policy (CSP), whose directives such as `script-src`, `style-src` and `font-src` limit what the page may load or run. Together they allow almost nothing external, so the skill says that widgets should be self-contained.

The first thing to include is the SDK itself. Importing `ext-apps` from a CDN is blocked because the import makes transitive SDK fetches, and the visible result is a blank rectangle where the widget should be. The fix is to inline the `ext-apps/app-with-deps` bundle; the skill's `iframe-sandbox.md` reference shows the bundle-inlining pattern.

Script behavior is limited as well. Inline event handlers are blocked, so markup with `onclick="..."` produces a widget that renders while its JavaScript does not run. Handlers should be attached with `addEventListener`. The script-src restriction also causes `eval` and `new Function` to raise errors. Widgets should do without them and read data with `JSON.parse`, as in this handler for a tool result:

```js
app.ontoolresult = ({ content }) => {
  const data = JSON.parse(content[0].text);
  renderUI(data);
};
```

Appearance follows the same rule. External CSS fails under `style-src`, so styles belong inline in a `<style>` tag. Fonts fail to load under `font-src`, so the skill recommends system fonts, for example `font: 14px system-ui`.